Three chores keep returning to the queue of an IT manager at an online retailer where developers run an AI coding tool on Amazon Bedrock. She issues a cloud credential to each developer, pushes settings out to each laptop, and maintains a separate tool just to work out who spent what.

Those are the three things that the Claude apps gateway replaces. The gateway is a self-hosted control plane for running Claude Code on Amazon Bedrock, Google Cloud, or Microsoft Foundry. Developers log in through corporate SSO (single sign-on), and the gateway does away with a cloud credential for every developer. Policy is enforced centrally, and settings no longer have to be pushed to every laptop. Cost is attributed per user, which removes the need for separate tooling to see each person's spending.